**Q: First week on the job, and I was handed a workspace ID for Claude Platform on AWS. Where does that go in a Java project?**

Put it in the `ANTHROPIC_AWS_WORKSPACE_ID` environment variable. The Anthropic Java SDK's `AwsBackend.fromEnv()` reads that variable, along with the AWS default region/credential chain. `AwsBackend.builder()` is the other way to create the backend.

`AwsBackend` comes from `com.anthropic:anthropic-java-aws`. That artifact is available in beta, and it is a different one from `anthropic-java-bedrock`, which serves Amazon Bedrock. Add it beside the base SDK at the same version:

```kotlin
implementation("com.anthropic:anthropic-java:3.27.0")
implementation("com.anthropic:anthropic-java-aws:3.27.0")
```

```java
AnthropicClient client = AnthropicOkHttpClient.builder()
    .backend(AwsBackend.fromEnv())
    .build();
```